Lucía works mostly in the terminal and launches remote work with `claude --cloud`. She has three Claude Code cloud environments, and her sessions keep landing in one that lacks the setup script her project needs.

The `/remote-env` command fixes this. Run in the Claude Code terminal, it opens a picker of her existing environments and makes her choice the default for cloud sessions created from the CLI:

```text
/remote-env
```

After she picks, later `claude --cloud` sessions use that environment, unless a higher-precedence settings layer sets the same `remote.defaultEnvironmentId` key.

The command does nothing beyond setting that default. It doesn't start a session, and it can't add or edit environments. When Lucía later wants a fourth environment or a changed variable, she manages that from the environment selector.